An on-call engineer once reran a half-finished job immediately and made things worse. Now writing a Claude Code slash command of her own, she wants its failure message to tell people what to check before trying again.

The recovery-guidance template in the documentation-patterns reference of the plugin-dev plugin's command-development skill (Anthropic's claude-plugins-official repository) does this. It warns that after a failed operation, changes may be partially applied, the system may be in an inconsistent state and manual intervention may be needed. Its steps follow a fixed order, with the retry last:

```markdown
  WHAT THIS MEANS:
  - Changes may be partially applied
  - System may be in inconsistent state
  - Manual intervention may be needed

  RECOVERY STEPS:
  1. Check operation logs: cat /tmp/operation.log
  2. Verify system state: /check-state
  3. If needed, rollback: /rollback-operation
  4. Fix underlying issue
  5. Retry operation: /retry-operation
```

The rollback in step 3 is conditional and happens only if needed.